API key authentication, through Claude Console or a supported cloud provider, is the method Anthropic says developers should use when building products or services that interact with Claude's capabilities. This includes developers who use the Agent SDK. OAuth subscription login is not meant for this, since it is designed for ordinary use of Claude Code and other native Anthropic applications. Anthropic sales handles questions about which authentication methods a given use case permits.